**What are the steps for getting a user into a Zoom Video SDK session from a React Native app?**

The partner-built Zoom plugin in the anthropics/knowledge-work-plugins GitHub repository describes this as a four-step session join pattern in its Video SDK React Native skill. First, your backend signs a Video SDK JWT, the JSON Web Token that the app will present when joining. Second, the app builds the join config, the object of settings for the session. Third, the app calls `joinSession` with that config. Fourth, the UI state is driven by event callbacks. Only the first step happens on the server; building the config, making the call and updating the interface all take place in the mobile app.